The color guidelines for plugin agents in the create-cowork-plugin component schemas, from Anthropic's anthropics/knowledge-work-plugins repository, match each value of the `color` frontmatter field to a kind of work. Blue and cyan are for analysis and review, green is for success-oriented tasks, yellow is for caution and validation, red is for critical and security work, and magenta is for creative and generation work. The sample `code-reviewer` agent uses `color: blue`.